**If I reach Claude through a cloud provider, the provider is always the one running the service, correct?**

That holds for some offerings and not for others, because the operator depends on which one you choose. Amazon Bedrock is operated by AWS, inside the AWS security boundary. Claude Platform on AWS, despite having AWS in its name, is operated by Anthropic. Claude Models on Google Cloud is operated by either Anthropic or Google.

Operator and billing are separate matters. Claude Platform on AWS is run by Anthropic but billed through AWS Marketplace, and Claude Models on Google Cloud is billed through Google Cloud whether Anthropic or Google operates it.